The 404 message `Local sessions are not available.` describes the state of the Claude Compliance API's local session endpoints, not of any one session. Local sessions are those that run on users' machines. While the endpoints are unavailable to your parent organization, every local session call returns this message, the list call too, whatever session ID is sent. The condition can be temporary, so keep the session IDs in your queue.